**Choosing the key for a `modelPricing` row in Claude Code**

Administrators set per-model rates in the `overrides` map of `modelPricing`, a managed setting available in Claude Code v2.1.242 or later. The key of each row decides which models the row prices, so pick it according to how developers reach the model.

**You want one rate for a model everywhere it runs.** Use a built-in model's ID, meaning a key that Claude Code itself uses for a built-in model. That can be the model's own ID, such as `claude-sonnet-4-6`, or its ID on Amazon Bedrock, Google Cloud's Agent Platform, or Microsoft Foundry. Such a row covers every dated snapshot ID and every provider-specific ID of that model.

**Your gateway exposes the model under its own alias.** Any key that is not a built-in model's ID, a gateway model alias for example, prices that single ID and no other. Two aliases need two rows.

**One ID needs a different rate from the rest of its model.** Add a row keyed by that exact ID. If a model ID equals one of your keys and also falls under a row keyed by a built-in model's ID, Claude Code prefers the exact match.

**Traffic goes through a Bedrock application inference profile.** Write the row for the model that the profile routes to. Claude Code applies that model's row to the profile after it has resolved the profile to the model. Resolution happens in one of two ways: through your `modelOverrides` map, which pairs Anthropic model IDs with provider-specific IDs, or through the `bedrock:GetInferenceProfile` lookup.